# Briefing: The RecordingManager Class in the Zoom Plugin

**Where it is.** Anthropic's knowledge-work-plugins GitHub repository contains a partner-built Zoom plugin, and its file `skills/video-sdk/windows/examples/cloud-recording.md` supplies C++ code for controlling cloud recording in Zoom Video SDK sessions on Windows. The official sample it names is `VSDK_CloudRecording` in Zoom's `videosdk-windows-rawdata-sample` repository.

**What it declares.** The header includes `<windows.h>` and `zoom_video_sdk_interface.h` and uses the `USING_ZOOM_VIDEO_SDK_NAMESPACE` macro. The constructor takes an `IZoomVideoSDK*`. The class exposes `StartRecording()`, `StopRecording()`, `PauseRecording()`, `ResumeRecording()`, `CanStartRecording()`, `IsRecording()` and `OnRecordingStatus()`. The last is called from the delegate, the object that receives SDK callbacks.

**How it holds the helper.** Cloud recording is driven through an `IZoomVideoSDKRecordingHelper`, returned by `getRecordingHelper()` on the `IZoomVideoSDK` instance. The class keeps it in `m_recordingHelper`, which starts as `nullptr`, and checks it for null before use.

**A difference to remember.** The control methods react differently to a missing helper. `StopRecording()` tries to fetch it:

```cpp
if (!m_recordingHelper) {
    m_recordingHelper = m_sdk->getRecordingHelper();
}

if (!m_recordingHelper) {
    return false;
}
```

`PauseRecording()` and `ResumeRecording()` make no such attempt and open with a single guard:

```cpp
if (!m_recordingHelper) return false;
```

Calling either one on a freshly constructed `RecordingManager` therefore returns false.